**Together, one after another, or held down**

Pressing Ctrl and A as a chord is written `"ctrl+a"`. Pressing Backspace twice in a row is written `"Backspace Backspace"`, with a space between the names. A single press of Enter is just `"Enter"`. Claude's browser use tool, `browser_toolset_20260801`, accepts all three forms in the `text` input of `key`. When the key or chord has to stay down for a span of seconds, the member to use is `hold_key`, whose `duration` runs from 0 to 30.